# Before and after: four results Prosper Global reported with Claude

Prosper Global, a global humanitarian organization, described four pieces of work done with Claude in a Q&A with Anthropic. All figures are the organization's own, given by Nayid Orozco, its AI Solutions and Delivery Manager.

| Work | Without Claude | With Claude |
|---|---|---|
| Market dataset analysis for Sudan research | About a week | A day and a half |
| Diagnosing a complex DHIS2 failure in Pakistan | Several days, if not weeks, for a senior developer | A single conversation |
| A research design | Estimated at roughly 280 hours | About 20 hours |
| Querying a million-row SQL database in Kenya | Dedicated engineering support | An MCP server the team built itself |

The cases differ in what they show.

**Sudan** left something reusable behind. The processing script from the analysis went into production, where it allows repeated analysis of market disruption and shifts.

**Pakistan** stands out for scale. DHIS2 is the health information system that Prosper Global supports for the national TB program, spanning 7 provinces and more than 15,000 facilities, and Claude helped the team diagnose its failure.

**The research design** is a saving in hours, but Orozco said the hours are not the whole gain. According to Orozco, the depth of work has expanded significantly, so teams can carry out more in-depth analysis and modeling than was previously possible.

**Kenya** concerns who did the work more than how long it took. Members of the JobTech Alliance team have no software engineering background, yet they built their own MCP server to query the database. Orozco described that as the kind of technical capability that used to require dedicated engineering support.